**What happened to Claude 3 models on February 19, 2026?**

*My notes say "all the Claude 3 stuff died Feb 19." A coworker says one of them lasted longer. Who's right?*

Your coworker is. On Anthropic-operated platforms, two models were retired on February 19, 2026: `claude-3-7-sonnet-20250219`, which had been deprecated on October 28, 2025, and `claude-3-5-haiku-20241022`, deprecated on December 19, 2025. For `claude-3-haiku-20240307`, that day was only the deprecation date, when it became no longer recommended while still functioning. Its retirement followed on April 20, 2026. All three are now Retired, so a Messages API request naming any of them on the Claude API gets a 404 `not_found_error`. Partner-operated platforms such as Amazon Bedrock set their own schedules, so dates there can differ.